Resource control policies (RCPs) take priority over IAM trust policies when Anthropic connects to an Enterprise Frontier Safeguards (EFS, in beta) customer-owned storage bucket on Amazon S3. Anthropic reaches the bucket by assuming IAM roles from its AWS account `804820989669`. If your AWS organization has an RCP that denies AWS STS actions to principals outside it, AWS turns down those assume-role requests no matter what the trust policies allow. **Test setup** in the Claude Console then fails at the IAM roles until the RCP makes an exception for Anthropic's account.